Archiving an MCP tunnel certificate from a shell takes no JSON payload when it goes through the Claude Admin API. The tunnel and certificate IDs sit in the URL, `$ANTHROPIC_API_KEY` is sent as a bearer token, and the POST body is empty:

```bash
curl https://api.anthropic.com/v1/organizations/tunnels/$TUNNEL_ID/certificates/$CERTIFICATE_ID/archive \
    -X POST \
    -H 'Content-Length: 0' \
    -H 'anthropic-version: 2026-10-21' \
    -H 'anthropic-beta: mcp-tunnels-2026-05-19' \
    -H "Authorization: Bearer $ANTHROPIC_API_KEY"
```

This command calls the beta Archive Tunnel Certificate endpoint, which is deprecated and will be removed after a migration window; `/v1/tunnels` on the Claude API supersedes it.